**Q: I set `CLAUDE_CODE_MAX_RETRIES` to 50 for overnight Claude Code runs, but it seems to stop at 15. Why?**

Claude Code 2.1.186 (June 22, 2026) capped `CLAUDE_CODE_MAX_RETRIES` at 15, so a value of 50 on its own doesn't take full effect. That release directed unattended sessions, such as your overnight runs, to `CLAUDE_CODE_RETRY_WATCHDOG` instead.

The two variables were connected in 2.1.199 (July 2, 2026). That version made `CLAUDE_CODE_RETRY_WATCHDOG` lift the cap of 15 on `CLAUDE_CODE_MAX_RETRIES`, and it also made the watchdog raise the default retry count for non-capacity transient errors to 300. To go past 15 retries, use the watchdog variable on 2.1.199 or later. Without it, the cap from 2.1.186 is what limits you.